A weather-alert drafting service in Python runs beside a SPIRE Agent, and its operator would like to drop the extra sidecar that only writes identity tokens to a file.

The Anthropic Python SDK accepts a token provider for Workload Identity Federation: a function returning the JWT-SVID, SPIRE's signed identity token, as a string. The SDK calls it before each token exchange, so the workload always presents an unexpired token. Pass it through `WorkloadIdentityCredentials`; here the py-spiffe library does the fetching:

```python
import os
import anthropic
from anthropic import WorkloadIdentityCredentials
from spiffe import JwtSource

jwt_source = JwtSource()

def fetch_jwt_svid() -> str:
    return jwt_source.fetch_svid(audience={"https://api.anthropic.com"}).token

client = anthropic.Anthropic(
    credentials=WorkloadIdentityCredentials(
        identity_token_provider=fetch_jwt_svid,
        federation_rule_id=os.environ["ANTHROPIC_FEDERATION_RULE_ID"],
        organization_id=os.environ["ANTHROPIC_ORGANIZATION_ID"],
        service_account_id=os.environ["ANTHROPIC_SERVICE_ACCOUNT_ID"],
        workspace_id=os.environ.get("ANTHROPIC_WORKSPACE_ID"),
    ),
)
```

With this in place, spiffe-helper is not needed.